A new tool category in the Python library of Anthropic's agent-sdk-workshop consists of a new server and a new catalog key. The server is created with the Agent SDK's `create_sdk_mcp_server()` and contains the tool function. The key is added to `TOOL_CATALOG`, the dict at the bottom of `tool_library.py`, and maps to that server and its full tool names.

```python
notifications_server = create_sdk_mcp_server(
    name="notifications", version="1.0.0",
    tools=[send_slack_message],
)

TOOL_CATALOG = {
    ...
    "notifications": (
        notifications_server,
        ["mcp__notifications__send_slack_message"],
    ),
}
```